**Retrospective: moving a research agent to Claude Opus 5.6**

Our agent ran on Claude Opus 5.5 through Claude Models on Google Cloud (Anthropic managed). Claude Opus 5.6 (`claude-opus-5-6`) launched there on December 21, 2026, alongside the Google managed offering, the Claude API, Amazon Bedrock (`bedrock-runtime`), Claude Platform on AWS, and Claude in Microsoft Foundry.

**What we did first.** We confirmed data retention. Claude Opus 5.6 requires 30 days unless an organization is eligible to use it with zero data retention (ZDR), and Anthropic asked anyone using ZDR or a cloud platform to check the requirement. We are on a cloud platform, so the check applied to us.

**What we caught in time.** The agent swapped its tool list between phases and shortened old messages. Editing a conversation's system prompt, tools, or earlier messages is a pattern that can break on Claude Opus 5.6, and the same warning covers moves from Claude Sonnet 5.5 to Claude Sonnet 5.6. We reworked that code while going through the Claude Opus 5.6 migration checklist, before the switch.

**What we missed.** Our progress pane showed thinking summaries live. On Claude Opus 5.6, as on Claude Sonnet 5.6, summaries arrive once the reasoning has ended, so the pane sat idle in staging. We added an elapsed-time indicator.

**What we adopted selectively.** Fast mode for Claude Opus 5.6 reached the Anthropic managed offering on launch day. Setting `speed: "fast"` yields faster output at premium pricing, so we set it for interactive sessions and left it off for overnight jobs.